Having defined an agent that splits real-estate neighborhood reports among copies of itself, a developer assumes his backend must now open one connection per helper. With multiagent sessions in Claude Managed Agents (beta), it does not: the client creates one session and reads one stream, while each delegated piece runs in its own thread inside that session. In the Python SDK, where `agent` is the coordinator he created with a `multiagent` block and `env` is his environment, the call looks like this:

```python
session = client.beta.sessions.create(
    agent=agent.id, environment_id=env.id, async_tools={"type": "enabled"},
    budget={"type": "limit", "max_list_cost": {"amount": "2500", "currency": "USD"}},
)
```

The call names the agent and environment, enables `async_tools`, and attaches a budget. Its amount is in cents, making this a $25.00 cap. The SDK adds the `managed-agents-2026-04-01` beta header itself, and multiagent needs no other header.